**What's the long gibberish `signature` string in Claude's thinking blocks?**

It's an encrypted copy of Claude's full thinking. In the Messages API, the reasoning Claude does before answering comes back in `thinking` blocks, and each block carries a `signature` alongside its text:

```json
{
  "type": "thinking",
  "thinking": "",
  "signature": "EosnCkYICxIMMb3LzNrMu..."
}
```

The string exists for Claude's use: in a later turn, Claude can pick up the full thinking from it. That holds even for a block like this one, whose `thinking` text is empty. The visible text is only ever a summary or nothing, while the signature holds the complete reasoning in encrypted form. To continue a conversation, send the blocks back unchanged, empty ones included.